After starting Claude Code with `claude --plugin-dir ./first-mod`, a student named Henrik looks for `/tally` in the command list and can't find it. He starts rereading the sentence the command is supposed to print, suspecting a typo there.

The problem lies earlier. `first-mod` is a Claude Code mod, a plugin whose code file, called the hooks module, adds the command when the session starts:

```javascript
on('session.start', async ($, e, next) => {
  await $.command.register({
    name: 'tally',
    description: 'Show how many tool calls Claude has made',
  })
  return next(e)
})
```

If `/tally` isn't in the command list, the hooks module didn't load. Henrik should look at loading first. Mods need Claude Code v2.1.287 or later, which `claude --version` shows, and the `modules` key in `hooks/hooks.json` must give the path to the code relative to that file, as in `"modules": ["./register.js"]`.